Patch quality is fine at a pottery-supply shop's online store, yet the bill for its Claude Opus 5.5 maintenance agent, set to `high`, keeps drawing questions. Swapping models is one idea, but lowering effort on the same model is the lever to try when costs are too high and quality is adequate. Effort is chosen per request and exchanges cost for intelligence.

Anthropic measured the trade on its SWE-bench Pro subset, with `high` as the reference. At `medium`, the default for Claude Opus 5.5, the score fell about 2.5 points and the cost per task was about 70% of `high`. At `low`, it fell about 8 points for about a third of the cost. These ratios come from unrounded costs, and each setting averages two runs from September 19 to 20, 2026. The developer can test `medium` on the store's own tasks first.